`default_config` and `configs` divide the work inside an MCPToolset, the `mcp_toolset` object that configures a Model Context Protocol (MCP) server's tools in Claude's beta MCP connector for the Messages API. The first gives the default for the server's tools. The second is an object whose keys are tool names and whose values are settings for those tools.

```json
{
  "type": "mcp_toolset",
  "mcp_server_name": "example-mcp",
  "default_config": {"enabled": false},
  "configs": {
    "tool1": {"enabled": true}
  }
}
```

Here tools are off by default, and `tool1` is enabled.